The QuickDesign skill gives Claude a single clarifying question to ask when a user provides a paragraph of speech-style text for a video: "Should the character SPEAK this (audio on, dialogue-matched), or use it as direction only?" Claude is to ask it once. On regeneration requests where the user's intent is obvious, the skill says to skip the question. The instruction appears in the reference file `script-and-duration.md` of the quickdesign plugin in anthropics/claude-plugins-community.